After a project manager gave Claude standing permission to update tickets, Owen, the Team plan owner, decided that a person should confirm each change in a connected app.

He can turn off Allow "Always allow" for connector tools in Organization settings > Capabilities, which applies to the unified Claude experience. Users then can't choose "Always allow" for connector tools that can make changes, so Claude asks each time. Read-only tools aren't affected.

The setting has gaps that Owen should know about. Claude might still edit a doc in Claude Docs without asking. It also doesn't cover scheduled tasks, or tasks on a member's computer in Automatically approve mode. To limit the ticket tool in scheduled tasks that run in the cloud, he sets that tool to Always ask or Blocked in Organization settings > Connectors.